`gateway_auth_source=entra` makes the Claude for M365 add-in send the user's own Microsoft Entra access token to your LLM gateway, which leaves no separate gateway token to store. The option depends on a gateway that validates Microsoft Entra tokens and on your own Entra app registration. The manifest must carry four keys: `gateway_auth_source=entra`, `entra_sso=1`, `graph_client_id`, and `entra_scope`. Run `/claude-for-msft-365-install:manifest` to get the steps.